**Telling one 403 from another**

Yusuf's automation adjusts workspace usage caps every night. One run failed with HTTP 403, and his log recorded only the status number, so he had little to go on.

The response body carries more detail. Set Workspace Rate Limits, the Claude API endpoint `POST /v1/organizations/workspaces/{workspace_id}/rate_limits/{rate_limit_id}` in the beta organization API, lists one specific error code: `sandbox_egress_restricted`, returned with HTTP status 403. That string is the value of `error.details.error_code` in the response body. Like any method, the endpoint can also return the general HTTP errors. Yusuf should log the body, check `error.details.error_code` for `sandbox_egress_restricted`, and keep a separate path in his script for the general errors.